A developer at a nonprofit branches on exact strings such as `"spam"` and `"star"`, and she wants Claude's answers about incoming mail limited to the values that her code handles. The `smart_classifier` example listener, a TypeScript script in the email-agent demo of Anthropic's claude-agent-sdk-demos repository, does this in the JSON Schema that it passes to `context.callAgent`, the method that asks Claude for a structured response. The `enum` keyword restricts `category`, `priority` and `suggestedAction` to fixed lists. The schema adds a string `reasoning` and a string array `suggestedLabels`. Four fields are in `required`, and `suggestedLabels` isn't one of them, so it is optional and her code should check that it exists before looping over it.

```typescript
schema: {
  type: "object",
  properties: {
    category: { type: "string", enum: ["urgent", "newsletter", "personal", "work", "spam"] },
    priority: { type: "string", enum: ["high", "normal", "low"] },
    suggestedAction: { type: "string", enum: ["archive", "star", "label", "none"] },
    reasoning: { type: "string" },
    suggestedLabels: { type: "array", items: { type: "string" } }
  },
  required: ["category", "priority", "suggestedAction", "reasoning"]
}
```